**Q: After we lowered effort, easy prompts started coming back with no thinking blocks. Adaptive thinking is still on. Bug?**

That's expected. In adaptive thinking, the mode where Claude determines when and how much to think, the effort level shapes both how frequently thinking happens and how deep it goes. At lower levels, Claude can skip thinking entirely when a problem is simple, which matches what you see.

Moving the other way, a higher level makes Claude think more readily and at greater length. If you want more reasoning, raise `output_config.effort` in your Messages API request. Where adaptive thinking is available, effort is the recommended way to control thinking depth. One exception holds at every level: in a tool-use loop, a follow-up request that only processes tool results can still skip thinking.